`user_id`, `rbac_group_id` and `rbac_group_name` are optional row fields in the Claude API's Get Chat Project Usage response (Claude Enterprise plan, `read:analytics` scope). `user_id` is present only when the request grouped by `user_id`, and `rbac_group_id` only when it grouped by `rbac_group_id`. `rbac_group_name` gives the RBAC group's display name. It is null if the group has been deleted or its name could not be resolved, so `rbac_group_id` remains the stable key.

```
GET /v1/organizations/analytics/apps/chat/projects?group_by[]=rbac_group_id
```